Once Anthropic approves a company that applied from a software vendor's link, the company still has to state how each organization is used (internal use or customer use), confirm the program requirements, and accept the terms. Before any of that, it reads what getting access changes. The work begins at https://portal.anthropic.com, the Verification Portal, with whichever setup button is displayed, **Finish setup** being one example. That button is found under **Programs** by opening the beta program **Enterprise Frontier Safeguards**.